**When a subagent hits an error, how do I know from the events whether it will come back?**

Look at which status event the session stream delivers. Claude Managed Agents (beta) separates the two kinds of error in a multiagent session. After a retryable error, you get `session.thread_status_rescheduled`, meaning the thread is rescheduling. After an unrecoverable error, you get `session.thread_status_terminated`. A third event, `session.thread_status_running`, marks a thread starting activity.

All three carry `session_thread_id` and `agent_name`, which let you follow one subagent through the changes. Be careful about reasoning backward from termination: an unrecoverable error is one cause of `session.thread_status_terminated`, and archiving a thread or ending an advisor consultation produces it too.